# Decision guide: does "AI Fluency for small businesses" fit your situation?

"AI Fluency for small businesses" is a course on Claude Academy. The cases below show who it serves and what it asks of you.

**You own a small business and want AI tools in your operations.** The course is aimed at exactly this audience.

**You have not worked out what you want from AI yet.** The first lesson addresses that. By its end, you should be able to do three things:

- Define what AI Fluency means and explain why it matters for small business owners.
- Put your values, goals and constraints into words, so that your collaboration with AI is more effective.
- Identify your objectives for integrating AI tools and capabilities into your business operations.

**You do not want to pay for an AI subscription.** None is needed to complete the course activities. An account at claude.ai is free to create.

**You already rely on an assistant other than Claude.** You can keep using it. Claude, the AI assistant made by Anthropic, appears in the examples, but the course welcomes whichever language model or chatbot you like, since what it teaches carries across different AI systems.

**You want a preview first.** The opening lesson has a 4-minute video that introduces the course, explains why AI Fluency is important for small business owners and previews what the program covers.